**Keeping company code out of model training in Claude Code**

An organization that sends code and prompts to Claude Code through a Team plan, an Enterprise plan, the API, a third-party platform, or Claude Gov does not have that material used to train Anthropic's generative models. Training becomes possible only if the customer has decided to supply data for model improvement, for instance by joining the Development Partner Program. This is Anthropic's data training policy for commercial users, which applies to Claude Code usage under commercial terms.